A yeast geneticist has her sequencing files and samplesheet ready, but she isn't sure whether the reference sequence for her organism is already on the lab workstation. The nextflow-development skill, part of the bio-research plugin in Anthropic's knowledge-work-plugins repository, settles this at the start of Step 5, Configure & Run. The pipeline run takes a reference genome as a parameter, and the skill checks that the genome is available before launching anything. A helper script, `manage_genomes.py`, handles both the check and the fetch:

```bash
python scripts/manage_genomes.py check <genome>
# If not installed:
python scripts/manage_genomes.py download <genome>
```

The skill lists R64-1-1 as the common yeast genome, so she would run `python scripts/manage_genomes.py check R64-1-1`. She needs `python scripts/manage_genomes.py download R64-1-1` only if the check shows that the genome is not installed.